**What does `csae_report` stand for in the Access Transparency reason codes? Is it the same category as `policy_violation_investigation`?**

They share a category but have separate meanings. In Access Transparency, Anthropic's audit record on the Compliance API Activity Feed, both codes explain why content was preserved, meaning kept beyond the standard retention window.

- `csae_report`: the content was preserved as evidence for a child safety (CSAE) report.
- `policy_violation_investigation`: the content was preserved during a Trust and Safety policy-violation investigation.

You find either value in an event's `reason_code` field. The other two codes in the set, `safety_review` and `incident_response`, describe content that was viewed.